An engineer at a toy retailer hears that an agent's web tools now obey the environment's host list, and must work out which of three Claude Managed Agents setups needs attention. A trend-spotting agent runs in the cloud with `unrestricted` networking, a stock agent is self-hosted, and a copywriting agent runs in the cloud with `limited` networking.

Only the copywriting agent is affected. The change of October 7, 2026 applied `allowed_hosts`, the environment's list of reachable hosts, to `web_search` and `web_fetch` in cloud environments with `limited` networking. Self-hosted environments and `unrestricted` networking do not limit these tools.

The engineer reviews the copywriting environment's `allowed_hosts` and adds any host that its web tools need, which also opens that host to the sandbox. This change requires no edit to the other two setups.